**Using a capability before it joins the standard API**

Experimental features and new model capabilities on Claude Platform can be used before they enter the standard API. Background compaction is one such feature: on select models, it lets a Messages API conversation keep going while a summary is written. A Python SDK application opts in by calling `client.beta.messages.create` with this argument:

```python
betas=["compact-2026-09-04"]
```

The value `compact-2026-09-04` is a beta header, the mechanism that grants this early access.